Every month an engineering lead at a food delivery startup sits through a numbers meeting. Someone notes that retention fell short of its goal, people nod, and the meeting ends with nothing assigned.

By the standard of the metrics-review skill in Anthropic's product-management plugin (GitHub repository anthropics/knowledge-work-plugins), that meeting failed. The skill holds that metrics reviews should drive decisions and states, "If the review does not lead to at least one action, it was not useful." When a metric is missing its target, the skill tells Claude not to just report the miss but to recommend what to do about it. For the startup, the retention line should therefore come with a recommended next step. The skill's guidance for a monthly review points the same way: identify 1-3 areas to investigate or invest in, and update priorities if the metrics reveal new information.